`cited_text` is the excerpt of up to 150 characters in a citation from the Claude API's web search tool, and it is excluded from token accounting. The citation's `title` and `url` receive the same treatment. None of the three adds to the input token count or to the output token count, so the `input_tokens` and `output_tokens` figures in a Messages API response's `usage` object do not include them.